**We just spun up a new workspace and I'd like to put it on an existing telemetry destination's list without resending everything else. What call does that?**

Use the Claude API's Add a Telemetry Destination Workspace endpoint, which puts a single workspace onto a destination's workspace list:

```
POST /v1/organizations/telemetry_destinations/{destination_id}/workspaces/{workspace_id}
```

Both identifiers go in the path: `{destination_id}` for the telemetry destination and `{workspace_id}` for the workspace being added. Each request adds one workspace. Workspace lists belong to destinations with `include` or `exclude` coverage, and a list can hold at most 1,000 workspaces, so keep that limit in mind as the list grows.